**Is Workload Identity Federation only for the big clouds?**

*I thought keyless Claude API auth needed AWS, Google Cloud or Azure. We have on-prem clusters and GitHub CI. Are we stuck with API keys?*

You aren't. Workload Identity Federation, which trades an OIDC identity provider's JWT for a short-lived Anthropic token, also works with these providers:

- **GitHub Actions:** CI workflows present the Actions OIDC token.
- **Kubernetes:** self-managed and on-premise clusters use projected service-account tokens.
- **Okta:** service applications use the client-credentials flow.
- **SPIFFE:** workloads present JWT-SVIDs issued by SPIRE or another conformant issuer.
- **Idira Secure Workload Access:** workloads present the SPIFFE JWT-SVIDs it issues.

Your clusters fit the Kubernetes option, and your CI fits GitHub Actions.